A quality-reference cell is a single declared probe run outside a Claude cost walk and marked as such in the plan. It is either the top tier at high effort (the top-right cell of the model × effort grid) or the frontier tier above the grid at low effort. It exists because the walk by construction never runs the expensive corner, so a migration that passes early leaves the quality ceiling unmeasured. Tight budgets can skip it.